**Half my org lives in Splunk, and the ML group keeps bringing up Arize. For traces of our Claude agents, do we have to rule one out?**

Neither needs to be ruled out, since Splunk and Arize AI are both Anthropic partners for Claude OpenTelemetry traces. Splunk is used to observe, evaluate and secure agents. Arize AI is a unified observability and evaluation platform for AI. They overlap on observing and evaluating, while Splunk's description adds securing agents.

The traces in question cover Messages API requests, tool uses and Managed Agents sessions. Each trace is the full record of one request through your system, and it's exported over the OpenTelemetry Protocol (OTLP) to a platform that accepts it, partner or otherwise.